**Q: I heard Claude context windows reach 1M tokens. Is that the budget Claude Haiku 4.5 is told it has?**

No, it is told 200k. Context windows go up to 1M tokens depending on the model, but context awareness, the feature through which the Claude API informs a model of its total and remaining context, exists only on Claude Haiku 4.5 and Claude Sonnet 4.5. On both, the reported token budget is 200k tokens, equal to the context window available to your request. Image tokens are included, so pictures in the conversation draw on the same 200k as text. Note that Claude Sonnet 4.5 is retired on Anthropic-operated platforms; partner-operated platforms follow their own retirement schedules.